Every machine on a factory floor gets its own control tool in a manufacturing monitor, and as plants come online the agent on `claude-opus-5-6` keeps gaining more. One day the Messages API answers with a 400 error whose `error.details.error_code` is `available_tools_limit_exceeded`.

Two count limits can produce that code under the `inline-tools-2026-09-15` beta for defining tools in a message. The request fails if, after any message, more than 10,000 deferred tools (those withheld with `defer_loading: true`) are available, or if more than 10,000 tools defined after the first user message are available. The count is checked after each message, so `tool_removal` blocks for idle machines should come before further additions push it over. Separate 4 MB size limits return the same code. The beta header is accepted on the Claude API, Claude Platform on AWS, Claude Models on Google Cloud (Anthropic managed) and Microsoft Foundry.